**Q: I suspect our conversion tracking is broken somewhere. I heard the Adspirer plugin can audit that, including the Meta Pixel. True?**

Yes. Adspirer's listing on the Claude marketplace says the agent performs conversion-tracking audits across GA4 (Google Analytics), Tag Manager and the Meta Pixel, which is Meta's website tracking code. It also offers conversion-funnel diagnosis, which examines the steps a visitor takes on the way to a conversion such as a purchase or a sign-up. Both belong to its reporting, analytics and attribution features. The plugin's tool list includes one named `audit_conversion_tracking`.